**Verify** and **Done** are the two buttons that close out linking a cloud account in Anthropic's Verification Portal. Click **Verify** after you have granted Anthropic verification access in the AWS account, Google Cloud project, or Azure subscription. Once the portal reports that the account is linked, follow any further prompts and then click **Done**. That opens the account's page, and a successfully linked account has the status **Linked** there.